Claude Models on Google Cloud (Anthropic managed) serves the beta Usage and Cost Analytics API at the organization-level base URL. Each endpoint has its own permission: `/usage`, which returns token and request counts, needs `usageAnalytics.list`, and `/cost`, which returns USD, needs `costAnalytics.list`. The platform also carries one of the Admin API's two legacy reports, `GET /v1/organizations/usage_report/messages`. The legacy cost report, `GET /v1/organizations/cost_report`, isn't available there.